**Why a law study plugin won't write the essay**

Writing a student's outline, case brief or essay for them would defeat the purpose of studying, in the view of the law-student README in Anthropic's claude-for-legal repository. For that reason the tool it describes confines itself to organizing the student's reasoning, questioning them Socratically and pointing out their errors, and it tags the citations in study materials so they get verified. The result is a scaffold for study rather than a model answer, and that rule applies to every output of the Law Student Plugin.